**Q: Half my Claude requests are routine and half are hard. Do I need a cheap model and an expensive model, or is there a dial?**

There is a dial, and it is called effort. Effort controls how many tokens Claude spends on a response, so you can trade depth for speed and cost while staying on one model.

It also changes how readily and how deeply Claude uses thinking, the reasoning it does before answering. Raise effort when hard questions get shallow answers, and lower it when routine requests cost too much or take too long. All thinking is billed as output tokens whether or not you see it. In Managed Agents, where an agent has no `thinking` field, you set effort on the agent's model.